Outbound traffic from a library-catalog enrichment job passes through a proxy with an allowlist. The job was just repointed from Amazon Bedrock to Claude Platform on AWS, and its calls are now blocked, because the list only names Bedrock hosts.

Each way of reaching Claude through AWS has its own host and its own API surface:

```
Claude Platform on AWS
  aws-external-anthropic.{region}.api.aws   Claude API, /v1/{endpoint}
Amazon Bedrock (bedrock-mantle)
  bedrock-mantle.{region}.api.aws           Messages API, /anthropic/v1/messages
Amazon Bedrock (bedrock-runtime)
  bedrock-runtime.{region}.amazonaws.com    Converse / InvokeModel
```

The developer adds the `aws-external-anthropic` host, with the region filled in, to the allowlist. The path needs attention too. Claude Platform on AWS serves the Claude API under `/v1/{endpoint}`, while `bedrock-mantle` puts `/anthropic` in front of its Messages path. Code written for `bedrock-runtime` speaks Bedrock's Converse or InvokeModel API, which is a different surface.